**The tools left over after the big group**

Wen is writing an internal training note for new bookkeepers about using Ramp with Claude. She has already grouped the twelve tools whose names start with `load_`, such as `load_cards` and `load_vendors`, and she wants to be sure her note doesn't miss anything else.

The Ramp listing in the Claude marketplace names five tools besides the `load_` group:

```
execute_query
clear_table
get_ramp_categories
submit_feedback
get_current_user
```

Two of these, `get_ramp_categories` and `get_current_user`, share the prefix `get_`. The other three, `execute_query`, `clear_table` and `submit_feedback`, each start with a different word. Adding these five to the twelve `load_` tools gives Wen all 17 tools named in the Ramp listing, so her note can list the two groups and account for every one.